An unedited transcript does not guarantee that earlier reasoning survives on the Claude API. With preserved thinking, on models such as Claude Mythos 5.1 or Claude Haiku 5.5, each `thinking` block is tied to its producing model as well as its conversation. If an application switches a conversation to a model unable to read those blocks, a preserved-thinking migration report keeps the loss apart from history-edit causes, noting which turns were affected and recommending a routing decision. The marker for this case is `model_binding_mismatch`.